The Tripadvisor plugin for Claude has a primary function, stated in its marketplace listing: "to ground accommodation planning in factual, real-time data along with opinions from other travelers." The statement names two inputs for planning a stay. One is factual, real-time data, and the other is the opinions that other travelers have given.